A greenhouse manager records temperature, watering volume and crop weight, and he wants to see which of these measurements move together. Correlation exploration in the `/explore-data` skill, from the data analyst plugin in Anthropic's knowledge-work-plugins repository, sets out how Claude should examine relationships between numeric columns. It computes a correlation matrix for all metric pairs, a grid showing how strongly each pair moves together. It flags strong correlations, where the coefficient's absolute value satisfies |r| > 0.7, for investigation. It also checks for non-linear relationships such as quadratic or logarithmic ones. The skill tells Claude to state explicitly that correlation does not imply causation. If watering and crop weight were strongly correlated, the pair would be flagged for a closer look, with that warning attached, rather than presented as proof that more water produces heavier crops.